How client data is handled, what administrators control and how the product fits a firm's compliance obligations: according to Anthropic, a wealth management firm needs exact answers on all three before switching on Cowork and linking it to its CRM, custodian and portfolio systems. Anthropic made this point when describing its webinar on security and compliance for Claude for Financial Advisors, scheduled for October 20, 2026.